**Code review: a project Skill for Claude Code**

A developer opened a pull request that adds a custom Agent Skill to a project. In Claude Code, a custom Skill is a directory containing a `SKILL.md` file, and the developer placed this one under `.claude/skills/`. The file as submitted:

```markdown
---
name: Claude_Release_Notes
description: Writes <b>release notes</b>
---

# Release Notes
```

**Location.** Approved. `.claude/skills/` is where project-based Skills live. A Skill meant only for the author would go in the personal directory, `~/.claude/skills/`. Claude Code plugins are another way to share a Skill.

**Name.** This needs three changes. Uppercase letters and underscores are outside the permitted set, which is lowercase letters, numbers, and hyphens. Lowercasing alone would still leave `claude`, one of the two reserved words that a name cannot contain (`anthropic` is the other). Length is fine, since the ceiling is 64 characters.

**Description.** Remove the tags, because XML tags are forbidden in both `description` and `name`. The text is non-empty and far below the 1,024-character maximum, but it covers only what the Skill does. A description also has to tell Claude when to use the Skill.

**Body.** Both required frontmatter fields are present, but nothing follows the title. The usual structure adds step-by-step guidance and concrete examples.

The revised file:

```markdown
---
name: release-notes
description: Drafts release notes from a list of changes. Use when the user asks for release notes or a changelog entry.
---

# Release Notes

## Instructions
1. Group the changes into features and fixes.
2. Write one sentence for each change.

## Examples
Request: "Write release notes for these five changes."
```